**Q: I assumed a federated connection always beats an allowed domain when both cover a host in Claude Tag. Is that wrong?**

Yes, it is. Agent Proxy, which handles Claude's outgoing requests, uses the allowed domain entry instead of the federated connection, for the requests the entry allows, in either of two cases:

* **Narrower scope**: the entry applies at a narrower scope than the connection, such as the channel when the connection applies to the workspace.
* **Same scope, added first**: both apply at the same scope, and the entry was added before the connection.

A bundle that reaches the channel through a channel rule counts as applied at the channel. Because a domain entry attaches no credential, the requests it handles go out with no token.